**When a credited retry has to drop settings**

Normally a retry that redeems a Claude refusal's token mirrors the refused request, but the fallback model may not accept every setting that the first request used. The API then names the offending fields, and the developer removes exactly those and tries again with the token unchanged. The 400 error that carries the list, part of the fallback credit beta (`fallback-credit-2026-07-01`), reads `fallback_credit_token: {fields} must be omitted from the retry to redeem the token`.